Two paths out of an agent's work need separate controls when you host the sandbox for Claude Managed Agents (beta). Web search and web fetch execute on Anthropic's servers, so their domain lists are the way to restrict them. MCP servers call for a review covering those the agent declares and those your application sets per session. For the sandbox's own traffic, recreate the limits a cloud environment would enforce in your firewall.